**Who can override the skill and plugin security scan?**

*We run Claude Enterprise, and I'm working out which of our people can unblock a flagged skill. Is it Owners only? And can a Caution label be cleared too?*

Owners aren't the only ones. An Owner, a Primary Owner, or anyone holding a custom role with **Libraries** set to **Can manage** can do it. The action is called allowing a version, and it handles both cases you mention: it lets through a skill or plugin version that the scan blocked, or it removes the warning from one marked **Caution**. The option is available only where the version's banner shows it, so some results can't be overridden. Whoever allows a version should read its files and trust its source.